**Making a rule hold every time in Claude Code**

You may want `.env` left untouched with no exceptions. Telling Claude so through CLAUDE.md or a skill amounts to asking, since both are instructions that Claude reads, and asking does not guarantee the result. Rules that can never be skipped need a mechanism that fires without Claude's decision. In Claude Code that mechanism is a hook, which runs at a lifecycle event; here, a `PreToolUse` hook that blocks the edit is what enforces the rule.